**How to review a draft from `/legal-clinic:draft` before showing it to your professor**

These steps are for a law clinic student holding output from the `/legal-clinic:draft` skill in Anthropic's claude-for-legal repository. They follow the student review checklist that the skill appends to each draft.

Start at the top. The header reads "AI-ASSISTED DRAFT — REQUIRES STUDENT ANALYSIS AND ATTORNEY REVIEW", followed by "This is a starting point, not final work product." and "Every [VERIFY] and [FACT NEEDED] flag must be resolved before filing."

1. Read the whole draft and ask whether it says what you want it to say.
2. Check every fact against the client's actual documents. The intake notes alone are not enough.
3. Work through each `[VERIFY: ...]` flag, which marks a legal or factual assertion that needs checking before filing. Resolve it with research or strike it.
4. Work through each `[FACT NEEDED: ...]` flag, which marks a fact that the document needs and the case notes do not contain. Fill it with verified information or remove that part of the document.
5. Assess the legal theory. Decide whether this is the right argument and whether better ones exist; that analysis is yours, not the draft's.
6. Confirm that the caption, service and format are correct under current local rules.
7. Complete the supervision step that your clinic's supervision style in CLAUDE.md calls for.

A third flag type may also appear inline. `[UNCERTAIN: ...]` means the skill was genuinely unsure about a point and chose to say so rather than guess.